**Q: How do I keep BigQuery queries from getting expensive?**

The sql-queries skill in Anthropic's knowledge-work-plugins Data Analyst plugin ties three of its BigQuery tips to bytes scanned and cost. Always filter on partition columns, usually a date, to reduce the bytes scanned. Avoid `SELECT *`, because billing is per byte scanned. Before executing a large query, preview its cost with a dry run. The skill's remaining BigQuery performance advice is to use clustering for columns that are frequently filtered within partitions, to use `APPROX_COUNT_DISTINCT()` for large-scale cardinality estimates (approximate counts of distinct values), and to write parameterized scripts with `DECLARE` and `SET`.